**Listing every exit your run handler should expect**

Code that handles the end of a Claude Managed Agents (beta) workflow run, one execution of an agent-written multi-agent program, has to cover more than normal completion. Failure, an expired lifetime, a stop by the agent, and session archival also finish a running run, which makes five causes in all. The handler should not assume the run was active just beforehand: a paused run can be stopped or archived and go straight from idle to the ended state.